"But it's right there in the instructions," says a developer at an online tutoring marketplace. The monthly signup count that Claude produced includes test accounts, although a line telling it to always filter them out exists halfway down the file.

The file is the `SKILL.md` of an Agent Skill, and the rule may not be prominent enough. The developer can share the current `SKILL.md` and the observation with Claude A, the instance that helps refine the Skill. Claude A might recommend any of three fixes: reorganizing the content so that the rule stands out more, strengthening the language, or restructuring the workflow section. Stronger language means a change such as this:

```text
Before: always filter test accounts
After:  MUST filter test accounts
```

After applying a change, the developer tests again on similar requests with Claude B, the instance that uses the Skill for real work.